A solo advisor in a two-person office has just adjusted a retired couple's portfolio and wants a written record of why, without starting from a blank document. Claude for Financial Advisors, an Anthropic plugin of ready-to-run workflows for Claude Cowork, covers this through its portfolio-rebalance-review skill. The skill includes a template called the Rebalance Rationale Memo, stored at `skills/portfolio-rebalance-review/templates/rebalance-rationale-memo.md` in the `anthropics/claude-for-financial-advisors` GitHub repository.

The memo's header carries a "Prepared by" field that reads `[Claude draft — for advisor review]`. That label fits the plugin's division of work: Claude gathers, organizes, summarizes, compares and presents information, while the advisor exercises judgment, makes the recommendation and gives the advice. The advisor therefore treats the memo as a draft to check and finish. The plugin is a reference implementation, provided AS IS, without warranty.